Tutorials and sample projects written a while ago may tell readers to use "sonnet 3.5", "sonnet 3.7", "sonnet 4" or "sonnet 4.0". None of these can be followed literally on the Claude API, because the models behind those names are retired; "sonnet 4" and "sonnet 4.0" are two names for the same model. Someone adapting such a tutorial has one suggested substitute in every case, Claude Sonnet 5.6, and should write its model ID as `claude-sonnet-5-6`.